Teams that host their own environment for the Claude Managed Agents beta can use a ready-made worker to drive it. Prebuilt workers exist for the `self_hosted` environment type. On the command line, their flags sit under `ant beta:worker`, and in code the SDK helpers have options of their own. Environment variables and filesystem paths are the remaining parts of a prebuilt worker's setup.